An object whose `type` is `"service_account_workspace_member"` represents a service account's membership in a workspace in the Claude API. In the example 200 response below, it also carries `workspace_id`, `workspace_role`, `service_account_id`, `implicit` and `created_by_actor_id`.

```json
{
  "data": [
    {
      "created_by_actor_id": "created_by_actor_id",
      "implicit": true,
      "service_account_id": "service_account_id",
      "type": "service_account_workspace_member",
      "workspace_id": "workspace_id",
      "workspace_role": "workspace_admin"
    }
  ],
  "next_page": "next_page"
}
```

Such objects fill the `data` array returned by List Workspaces For Service Account, `GET /v1/organizations/service_accounts/{service_account_id}/workspaces`.